**Changing the 2,048-character cap on MCP descriptions in Claude Code**

Claude Code caps MCP tool descriptions and MCP server instructions at 2,048 characters. A developer whose MCP server has descriptions longer than that gained a way to change the cap in version 2.1.280, released September 22, 2026. The adjustment affects all MCP servers in the session together, so it reaches beyond the one server that prompted it. It is made through this environment variable:

```
CLAUDE_CODE_MAX_MCP_DESCRIPTION_LENGTH
```